**It's been half an hour since I gave a workspace its first customer-owned bucket and the bucket is still empty. At what point do I escalate?**

Escalate at 4 hours. With Enterprise Frontier Safeguards (EFS, in beta), when a workspace with no bucket starts to use yours, the change usually takes effect within 10 minutes, but it can take longer even when setup succeeded. Keep sending test requests with no sensitive data and watch `slab/` and `safeguards-data/slab/`. If no new objects have appeared under either prefix 4 hours after you made the change, contact your Anthropic account team.

On Claude Platform, Messages API requests to the workspace can return a 503 error with the code `storage_not_ready` during the wait. If that happens, try again in a minute.